The off default in Claude Tag also covers Slack channels that Claude is invited to in the future. Once an organization has finished the steps that turn Claude off by default, which include an owner disabling **Enable Claude Tag in Slack** in claude.ai, a later invitation doesn't activate Claude. The new channel inherits the default, and Claude stays off there. Approving it means setting it up with `enabled` set to `true` through the Claude Tag API (beta, Claude Enterprise organizations only).